Claude Haiku 5.5 pricing depends on prompt length, with the dividing line at 100,000 tokens.

| Prompt length | Input, per million tokens | Output, per million tokens |
| --- | --- | --- |
| Up to and including 100,000 tokens | $0.10 USD | $0.50 USD |
| Over 100,000 tokens (long-prompt prices) | $0.50 USD | $2.50 USD |

A developer who wants to know which row covers a particular document can run token counting, which reports a prompt's size in tokens, using the `claude-haiku-5-5` model.